`request-id` comes back among the headers of Claude API responses and holds an identifier that is globally unique to the request. A typical value looks like this:

```
request-id: req_018EeWyXxfu5pfWkrYcMdjWG
```

Its practical use is in support conversations. If you contact support about a specific request, copy this header's value into the message so that the exact call is identified.